**The delegation sentence in a research lead's `system` prompt**

The `system` prompt of a research lead in Claude Managed Agents (beta) addresses its worker by the worker's agent `name`, "Web researcher", while the roster holds the ID. One sentence sets three rules: which questions to delegate (independent, reading-heavy ones), how much to put in each spawn (one self-contained task), and how to schedule them (several in parallel). A spawn starts the worker in its own thread. The prompt passed to `client.beta.agents.create` in the Python SDK begins:

```text
Plan the work. Delegate each independent, reading-heavy question to Web researcher, one self-contained task per spawn, several in parallel.
```